**Users paste CSV rows into chat because the agent can't open the file**

Staff at a farm-supply cooperative copy harvest data into messages by hand. Their agent runs on self-hosted Claude Managed Agents with Kubernetes sandboxes, and the server already has a file store for the Files API (in preview there), yet nothing attached to a session shows up in the sandbox.

Kubernetes deployments need file copying switched on separately. In the sandbox values file of each environment, the operator makes two settings:

- `sandbox.files.enabled` is set to `true`.
- `sandbox.workspace.size` is set large enough for three things together: a session's attached files, its outputs and its working directory.

Beforehand, the `cma-filesync` image must be built, and all sandbox images must be built with the scripts and `ant` version in the release's archive, or new sandbox pods can't run any session. A sandbox chart upgrade then applies the values.